Redtail, Wealthbox or Salesforce supplies the basic household facts when `/pre-meeting` runs on a real client, according to the Miller demo in the Claude for Financial Advisors plugin from Anthropic. In that fictional sample the facts are Jordan (61) and Casey (58) Miller, clients since 2016, $2.41M in assets under management across 4 accounts, a Moderate risk profile with a 60/35/5 target, and Jordan turning 62 in March. These CRM details sit under the heading Client Snapshot.